**Canceling a Claude batch with a gcloud token**

Running `gcloud auth application-default print-access-token` yields the bearer token for canceling a Message Batch through `claude.googleapis.com`. Three variables fill the URL: the Google Cloud project, the workspace ID and the batch ID. The request is an empty POST, declared with `Content-Length: 0`.

```bash
curl https://claude.googleapis.com/v1/projects/$ANTHROPIC_GOOGLE_CLOUD_PROJECT/locations/global/workspaces/$ANTHROPIC_GOOGLE_CLOUD_WORKSPACE_ID/invoke/v1/messages/batches/$MESSAGE_BATCH_ID/cancel \
    -X POST \
    -H 'Content-Length: 0' \
    -H 'anthropic-version: 2026-10-21' \
    -H "Authorization: Bearer $(gcloud auth application-default print-access-token)"
```

The command calls the beta Cancel a Message Batch endpoint as offered on Google Cloud (Anthropic managed).